Extensions are off on a test PC at a nursing home operator, but Mei can't tell whether her new registry values did that or something else did. She is preparing Cowork (local mode) for the Claude Enterprise HIPAA configuration and wants to see what the app actually picked up.

Claude Desktop's diagnostic report shows what it read from the Claude Desktop policy, the settings that a device management tool installs on macOS or Windows. Mei goes to **Help > Troubleshooting > Generate Diagnostic Report** and clicks **Export to file**. In the saved `.zip` file, `managed-config.txt` lists `isLocalDevMcpEnabled` and `isDesktopExtensionEnabled`, each with its value, marked as a default if the policy didn't set it. If the report has no `managed-config.txt`, Claude Desktop read no key from the policy. The keys are applied at startup, so she quits and reopens the app first.